**My understanding is that parallel agents never pass work to each other, and that I can either call all of them or pick some per task. Is that right?**

Yes on both counts. In the concurrent orchestration pattern that Anthropic's "Building Effective AI Agents" guide describes, where several agents work simultaneously on one task, the agents operate independently and do not hand off results to each other. There is one nuance: an individual agent might invoke additional agents using its own orchestration approach. As for which agents run, the pattern supports two modes. It can make deterministic calls to all registered agents, or it can select agents dynamically based on what the task requires.